A drop from $10 to $8 USD per million input tokens, and from $50 to $40 USD per million output tokens, is what you get by moving from Claude Fable 5.1 or Claude Mythos 5.1 to Claude Fable 5.2 or Claude Mythos 5.2. For cache hits and refreshes, all four models multiply base input by 0.025. On the two 5.2 models, that works out to $0.20 per million cache read tokens.